A user researcher, Hana, shares a Claude Code setup with the two engineers on her team. She cares about collecting feedback from customers, keeping the team's PostHog reporting views in order, and seeing how much the product's AI features are used. She wonders whether the engineers' tooling has anything for her.

It does, if they use the PostHog plugin for Claude Code. Among the plugin's 12 slash commands are three that cover her work:

```
/posthog:dashboards
/posthog:surveys
/posthog:llm-analytics
```

According to the plugin's marketplace listing, `/posthog:dashboards` is for dashboard administration, `/posthog:surveys` is for user surveys, and `/posthog:llm-analytics` is for AI usage tracking. They sit alongside commands for feature flags, insights, experiments and errors. To use them, Hana installs the plugin with `claude plugin install posthog` and authenticates via OAuth with the `/mcp` command.